Reviewing automation for his team, a DevOps lead called Kwame asks how one workflow entry manages to carry out several things, and where those things are written down. He is examining the Claude Code base action, the GitHub Action in the `base-action` directory of anthropics/claude-code-action that runs Claude Code within GitHub workflows.

The base action follows the composite action pattern, and it uses that pattern to orchestrate multiple steps. Its CLAUDE.md lists this among the action's key design patterns.

To see the steps themselves, Kwame opens `action.yml`, the action definition, which defines the inputs, the outputs and the composite action steps. The action's README describes the whole as a thin wrapper that installs and runs Claude Code with the inputs provided, and notes that the action's own setup steps run from the working directory.